Leading colleagues through the 4D Framework in one's own voice, with materials adjusted to fit the room, is the purpose of Claude Academy's AI Fluency for pK-12 Train the Trainer kit. Trainers carry its three pieces (deck, facilitator guide, and learner workbook) back to the building where they work and adapt them for that setting.